To measure what its custom instructions and skills really contribute, the maker of a résumé-polishing tool wants one bare baseline run with both removed. In Claude Managed Agents (beta), a session created with an `agent_with_overrides` object can clear an agent field for that session only. The field is set to `null` (`None` in Python), or to an empty array when it is a list field. For `system` and `skills`, clearing works without exception:

```python
baseline = client.beta.sessions.create(
    agent={
        "type": "agent_with_overrides",
        "id": agent.id,
        "system": None,
        "skills": [],
    },
    environment_id=environment.id,
)
```

The other three fields are stricter. `model` can never be cleared. Clearing `tools` returns a 400 error when the session's effective `skills` is non-empty. Clearing `mcp_servers` returns a 400 error while the effective `tools` still contains an `mcp_toolset` referencing one of the agent's servers.